**`updateViaUpdatesHost` in Claude Desktop**

`updateViaUpdatesHost` is a boolean managed configuration key that makes Claude Desktop check for updates on releases.claude.com. It first shipped in v1.26832.0, dated 2026-08-06. The name shown here is the MDM key for plist or registry deployment. Its JSON equivalent, for local-file or bootstrap remote configuration, is `autoUpdate.viaUpdatesHost`:

```json
{
  "autoUpdate": {
    "viaUpdatesHost": "<boolean>"
  }
}
```